**Corporate proxy and LLM gateway in Claude Code**

A corporate proxy and an LLM gateway are separate configurations for Claude Code, and an organization with specific network or management requirements may need one or both. The corporate proxy routes traffic through an HTTP/HTTPS proxy server. The LLM gateway is a service between Claude Code and the cloud provider that handles authentication and routing. Choosing one does not rule out the other, because Claude Code supports using them together.